Compared with the simpler streaming loop, the reference custom tool loop for Claude Managed Agents (TypeScript, beta sessions API) differs in concurrency and error handling. It answers tool calls side by side and retries failed sends of events. When a tool throws, its `run` function catches the error and still sends a result:

```typescript
try {
  text = await callTool(call.name, call.input, signal);
} catch (error) {
  text = `Tool failed: ${error}`;
  isError = true;
}
```

Here `callTool` is your function that executes the tool. The simpler loop stops on a tool error or a failed send.